"Works locally but not in prod" is one of the common failure modes in the Meeting SDK Signature Playbook, a reference in the partner-built Zoom plugin for Claude. For a Zoom Meeting SDK integration that behaves this way, the playbook names two usual causes. One is environment variables or a secret that differ between the two environments, and the other is clock skew on the production server.